Inside a hair-salon booking app sit two planned Claude features. Owners will ask for help wording promotions and replies to reviews. Separately, every incoming text from a client gets labeled "book", "cancel" or "other", in huge numbers across all salons, and the label has to come back quickly.

Claude Platform has a model suited to each. Claude Sonnet 5.6 (`claude-sonnet-5-6`) is for everyday tasks and has the best combination of speed and intelligence, which matches the owners' writing help. Claude Haiku 5.5 (`claude-haiku-5-5`) is the fastest Claude model and is intended for high-volume, latency-sensitive tasks, which matches the labeling. The developer sets the model per request in the Messages API, so the writing feature sends `claude-sonnet-5-6` and the labeling feature sends `claude-haiku-5-5`.